**When Claude pauses a long answer and hands me a token, who is keeping the half-finished turn? And could someone who has that token see what's in it?**

You hold the token, and that is why a pause adds no retention under zero data retention (ZDR). With Resumable Messages, a beta on the Messages API, a paused turn returns a resumption token to your application, and you send it back to continue the turn. Whoever holds the token can't read the output in it, because the token is opaque. Two limits remain. Each model's own data retention requirements still apply, and message threads and Message Batches aren't ZDR-eligible with or without Resumable Messages.